**Frequently asked questions: destinations for Claude tracing data**

*Which protocol does the receiving platform need to speak?*
It needs to accept OTLP, the OpenTelemetry Protocol. The Claude API and the Anthropic SDK record Messages API requests, tool uses and Managed Agents sessions as OpenTelemetry traces. A trace covers one request's whole path through your system, and a span is a single step inside it. Any backend that ingests OTLP can take them, whether or not Anthropic lists it as a partner.

*How many partners are there, and who are they?*
There are 19. In alphabetical order they are Amazon CloudWatch Omni, Arize AI, Braintrust, Databricks, Datadog, Dynatrace, Elastic, Grafana Cloud, Honeycomb, Langfuse, LangSmith, Mixpanel, New Relic, PostHog, Pydantic Logfire, Raindrop, Sentry, Snowflake and Splunk.

*Is there an Amazon option?*
Amazon CloudWatch Omni is on the list. Its stated purpose is to let you build, observe, evaluate and optimize your agents.

*We mostly want to find out why an agent went wrong. Which names should we read about first?*
Sentry is aimed at debugging, both for broken code and for agents that misbehave. Pydantic Logfire offers production-grade observability for AI and for general use.

*Does picking a partner change anything in setup?*
It affects content limits. In Full content mode, where spans carry prompts and responses, a span holds up to 0.75 MB of content by default. When you select a partner as the **Provider** in the Claude Console, the Console sets a limit which that platform accepts.

*Who can add a destination?*
API tracing is set up in the Console or with the Admin API and requires Admin permission. It is supported on the Claude API, Claude Platform on AWS and Claude Models on Google Cloud (Anthropic managed). SDK tracing is configured in code and needs no permission.